API keys aren't the only credentials that can fail on the Claude API calls restricted from `limited` sandboxes in Claude Managed Agents (beta), so an audit covers every type. To surface self-hosted worker credentials, look for `ANTHROPIC_ENVIRONMENT_KEY` and `ANTHROPIC_WORK_SECRET`. Claude API access tokens turn up under `ANTHROPIC_AUTH_TOKEN`, `ANTHROPIC_PROFILE` and `fdrl_`. For API keys and Claude Code routine tokens, the strings are `ANTHROPIC_API_KEY`, `sk-ant-` and `claude_code/routines`.